A freelance web developer sees `Installation was killed before it could finish (exit code 134)` on his Mac and starts quitting apps to free memory. That effort is aimed at the wrong cause. The Claude Code installer's exit code identifies which problem to look up, and two codes map to named errors:

* **134 on macOS** corresponds to the `dyld: cannot load` problem.
* **132** corresponds to the `Illegal instruction` problem.

He should follow the troubleshooting steps for `dyld: cannot load` on macOS. The platform matters for 134: on Linux, the same code is not tied to that error, and the right step there is to open a GitHub issue with the operating system and full installer output. Freeing memory is the fix for exit code 137 on Linux.